Halfway through a change to the interactive client, a backend developer wants quick feedback after every edit without rerunning everything, and then one complete pass before he pushes. He is working in the anthropics/claude-agent-sdk-python repository, home of the Claude Agent SDK for Python, and its CLAUDE.md file gives a pytest command for each need.

```bash
# Run all tests
python -m pytest tests/

# Run specific test file
python -m pytest tests/test_client.py
```

Pointing pytest at the `tests/` directory runs all of the tests. Naming a single file in place of the directory runs only that file, and `tests/test_client.py` is the example CLAUDE.md gives. While he iterates, the developer runs the second command. When the change looks finished, he runs `python -m pytest tests/` for the whole suite.